**Q: Which topics does Anthropic single out as model-specific when prompting Claude Fable 5.2? And does that cover Claude Mythos 5.2 too?**

Yes, Anthropic's model-specific prompting patterns cover both Claude Fable 5.2 and Claude Mythos 5.2. They address ten areas:

- effort
- early stopping
- approvals
- code ownership
- progress updates
- subagents
- caution that builds up
- prompts and harnesses designed for earlier models
- final reports
- refusals

The practical way to use the list is to begin with whichever area matches the behavior you see. An agent that ends its turn with work left over points you to early stopping, for example. Techniques that apply across all current Claude models are covered separately, in Anthropic's general prompting best practices.